Session deletion in the Code tab of Claude Desktop became more thorough in v2.9939.2 (2026-09-24). Deleting a session began to remove its Claude Code transcript and related files from the user's computer as well. Because those files are gone, the Claude Code CLI command `claude --resume` can no longer reopen a session that was deleted in the app.